**Open Auth Settings** is the MCP inspector control that leads to an OAuth access token for testing the MCP connector (beta) of the Claude Messages API. With Node.js installed, start the inspector:

```bash
npx @modelcontextprotocol/inspector
```

Set **Transport type** to **SSE** or **Streamable HTTP** and enter the Model Context Protocol (MCP) server's URL. Click **Open Auth Settings**, then **Quick OAuth Flow**, and authorize. In **OAuth Flow Progress**, click **Continue** until **Authentication complete** is reached. Copy `access_token` into the `authorization_token` field of the MCP server configuration.